**I'd like to hand Idiolect a few of my old pieces so Claude can pick up my style. Am I right that those stay private?**

That matches what Idiolect states. Its listing in the Claude marketplace says, "Your writing samples stay private." The samples are the few things you have actually written that you provide when you capture your voice, a step done once. Idiolect builds a portable profile of how you write from them, so that Claude can write in your voice instead of a generic AI voice. The privacy statement is the listing's claim about the plugin, and it is made in that single sentence.